**Is there sample code for a Claude for Office bootstrap endpoint, or do I start from zero?**

There is a sample. The bootstrap command of the claude-for-msft-365-install plugin, in the anthropics/financial-services GitHub repository, points to a runnable Python/FastAPI reference handler at `examples/python-bootstrap/`. It is offered for anyone who wants something to copy.

A bootstrap endpoint is the HTTPS GET handler you host, which the add-in calls at startup to receive per-user JSON config. The reference includes RBAC (role-based access control) for two response keys: `skills`, the array of skills loaded for a user, and `mcp_servers`, the array of MCP servers the add-in connects to for that user. If you want a handler built for you instead, `/claude-for-msft-365-install:bootstrap` tells Claude to write one.